# Questions and Answers: Researching an Investment Team's Archives with Claude Enterprise

These answers reflect what Anthropic says in its guide "The AI investment firm" about using Claude to research a team's archives, one of the front-office use cases it covers.

**What does Claude Enterprise connect to for archive research?**
The guide names three systems: internal document search, vendor data and the research management system.

**Why does that matter for the answers a team receives?**
Since Claude Enterprise is connected to all three, teams get answers that cite multiple sources.

**Can Claude see every document the firm holds?**
Not through connectors that each person signs in to. A connector is a link Claude uses to pull data from another system. When a person signs in to one individually, it operates under that person's existing permissions, so Claude reaches only the documents that the person has access to. If two colleagues have different document access, Claude's reach through such connectors differs for each of them in the same way.

**How do private-markets teams use this?**
They ask Claude for two things, according to the guide. One is getting up to speed on a new investment. The other is tracking portfolio performance.

**What result does Anthropic claim?**
For archives specifically, the guide says analysts can search the team's past notes and models. For front-office research and diligence as a whole, it says analysts and deal teams can cover more names and deals.